`vertical-shorts-and-reels` is a skill in the VideoDB plugin for Claude that turns a long video into vertical Shorts, Reels or TikToks. The moments are picked for the user. According to the plugin's marketplace listing, the skill is meant for requests where the user wants the best parts, highlights, funniest moments or strongest hooks found.